A public library's reading-recommendation assistant on Claude Opus 5.5 scored well on its eval last month, and the developer plans to use that score as the "before" picture for repairs to history handling. The repairs address prefix breaks: edits to `system`, `tools` or earlier messages that make later `thinking` blocks fail the preserved-thinking check.

The baseline for such a migration is two numbers, recorded before any fix from a probe of one test slice: the share of conversations with at least one prefix break, and the turn at which each first breaks. Conversations are the unit because one stale block fails again on every later request that replays it. The existing eval score for the current harness is written down as well, but it is a clean baseline only if those eval runs got no 400s from the check.